At an orthopedic practice, a medical coder reads each visit note and works out which diagnoses go on the claim. He would like to test whether Claude can get from the note to billable codes.

Anthropic's Claude for Healthcare plugin includes the `icd10-cm` skill for this. It turns clinical notes into claim-ready ICD-10-CM diagnosis codes via the ICD-10 connector. The plugin connects a hosted server named ICD-10 Codes through its `.mcp.json` file, with no setup required. The skill sits at `skills/icd10-cm` and is listed for payers and providers. The README at the root of the anthropics/healthcare repository describes it as extracting billable codes "the way a professional coder builds the claim." The plugin is experimental and provided as-is for evaluation against test or sandbox systems, so his trial should run there.